**I handle software contracts. How was Syracuse University planning to license new Anthropic releases for the whole campus?**

Through a consumption-based licensing model, which was still in the works when Jeff Rubin described it. Rubin, the university's Senior Vice President and Chief Digital Officer, said in Anthropic's customer Q&A that Syracuse was working with Anthropic on such a model. The purpose he gave was that the entire university could use whatever Anthropic releases, without having to renegotiate each time something new comes out. He mentioned it while discussing what was next for Syracuse, just after noting that Claude Code had been turned on for IT staff as a pilot.